Marta runs customer support for an online furniture shop, and she has set up an automated agent to handle routine cases. Her worry is the moment when the agent wants to send a large refund: she would rather a real person signed off before money left the account.

Countersignatory, a plugin in the Claude marketplace, is built for this kind of step. It is an exchange where software buys a bounded human judgment at a published spot price. When an agent reaches a step it should not take alone, such as sending a refund, publishing a page or accepting a label, it can price the task, buy it and get a named human's answer back. Marta's agent could therefore pause at the refund, purchase an approval from a person and read the answer before continuing.